Omar runs a dental-supply shop. This year he paid a web consultant USD 900, a landlord far more than that, and a part-time photographer USD 450. He wants to know which of them need a form.

The tax-season-organizer skill in Anthropic's small-business plugin sorts payees against a USD 600 threshold, which is US law:

- Payees paid at least USD 600 for services (contractors, freelancers, consultants) are flagged for a 1099-NEC.
- Payees paid at least USD 600 for rent, attorney fees, or prizes and awards are flagged for a 1099-MISC.
- Payees paid USD 400–USD 599 get a near-threshold alert, because they are close enough that the accountant may want to verify the total.

Under these rules Omar's consultant is a 1099-NEC candidate, the landlord a 1099-MISC candidate, and the photographer gets the alert. The result is prep material for his accountant.